**I assumed `auto` meant my agent would never stop and wait for me, yet it just paused on a tool call. What happened?**

The `auto` permission policy in Claude Managed Agents can pause. When the server evaluates a call, reaches no determination and holds it for your approval, the tool-use event carries these fields:

```json
{
  "evaluated_permission": "ask",
  "evaluation": {
    "type": "auto",
    "evaluated_permission": { "type": "ask", "reason_code": "indeterminate" }
  }
}
```

The session pauses exactly as it would under `always_ask`. Answer with a `user.tool_confirmation` event whose `result` is `allow` or `deny`:

```json
{ "type": "user.tool_confirmation", "tool_use_id": "sevt_abc123", "result": "allow" }
```

A client that uses `auto` therefore still needs code to handle `"ask"` outcomes.